**Q: What's the minimum I need in a project's prompt folder for the riv2025-long-horizon-coding-agent-demo?**

One file: `BUILD_PLAN.md`, the full project specification. In this archived demo, the session manager `claude_code.py` loads project files from `prompts/{project_name}/`, and only the build plan is required there. Three others are optional: `EXAMPLE_TEST.txt` for example test patterns, `DEBUGGING_GUIDE.md` for project-specific debugging tips, and `system_prompt.txt` for a project-specific system prompt.

Whatever the project folder contains, three shared prompts in `prompts/` are always loaded: the base `system_prompt.txt`, a general `DEBUGGING_GUIDE.md`, and `FRONTEND_AESTHETICS_GUIDE.md` for UI design guidance. The names `system_prompt.txt` and `DEBUGGING_GUIDE.md` can thus exist at both levels.